"Ship your first Managed Agent" was a workshop session on the Code w/ Claude 2026 program. Koki Yoshida of Anthropic led it, and it was scheduled for 11:00 – 11:45, a 45-minute slot. On the day's schedule it followed another workshop, "How we Claude Code" with Jason Schwartz of Anthropic (10:00 – 10:45), and came before "Agents that remember" with Sam Jiang of Anthropic (12:00 – 12:45).